**Q: During code review someone flagged the line "Use the create_issue tool" in my Agent Skill. The spelling is right, so what could break?**

The line lacks the name of the server that provides the tool. `create_issue` lives on an MCP (Model Context Protocol) server, and without the server prefix Claude might fail to locate it, producing a "tool not found" error. The risk is greatest when multiple MCP servers are available.

Switch to the fully qualified name, which follows the format `ServerName:tool_name`:

```markdown
Use the GitHub:create_issue tool to create issues.
```

The guidance for Agent Skills is to always write MCP tool names this way, so apply the same fix to every other MCP tool your Skill mentions.